A freelance web developer named Tomasz notices two odd things in Claude Code. A conversation from six weeks ago has vanished from the `/resume` picker, the list of past sessions, and nothing warned him. Meanwhile, a few other transcripts of about the same age are still on disk.

Both observations fit how Claude Code enforces `cleanupPeriodDays`, the setting for how many days it keeps session transcripts and other application data, which defaults to `30`. The deleting is done by a background sweep. That sweep shows no message when it removes a transcript, and a deleted session drops out of `/resume`. Claude Code sometimes delays or skips the sweep, so files can survive past the period. If Tomasz wants older sessions to stay available, he should raise `cleanupPeriodDays` in one of his settings files.